**Is there a ready-made Claude skill for making things look like they came from Anthropic?**

Yes. Anthropic's GitHub repository anthropics/skills includes one called brand-guidelines, defined in `skills/brand-guidelines/SKILL.md` under the title "Anthropic Brand Styling". A skill is a folder of instructions, scripts and resources that Claude loads dynamically for a specialized task. This one takes Anthropic's official brand colors and typography and applies them to "any sort of artifact that may benefit from having Anthropic's look-and-feel." Its description also says when to reach for it: "Use it when brand colors or style guidelines, visual formatting, or company design standards apply."